A car-rental company manages its cluster from Git, and merged changes go live by themselves. An engineer needs to stage a corrected address for Claude's link to the fleet system without it shipping yet.

Correcting a Claude Enterprise MCP tunnel's domain or ID requires editing first and deploying later. Argo CD's automated sync deploys each edit immediately, so on an Argo CD install the engineer prepares in this order:

1. Turn off automated sync.
2. Record the current value of `setup.skip`, then set it to `false`.
3. Edit `tunnel.domain` or `tunnel.id` in the values, leaving it undeployed.

Those keys come from the Helm instructions, which Argo CD installs follow wherever Argo CD has none of its own. The same fallback covers `kubectl apply` installs, including Kustomize. Research preview tunnels need release 3.0.0 or later.